A 400 error on a Claude API request with server-side refusal fallback can come from the beta value, since only two `server-side-fallback-*` values are accepted. Of those, `server-side-fallback-2026-07-01` serves both shapes of the parameter: a list of models and the string `"default"`. The earlier `server-side-fallback-2026-06-01` serves the list shape only. The parameter in question is `fallbacks`, and these TypeScript SDK fields for `client.beta.messages.create` pair its scalar form with the beta it requires.

```typescript
betas: ["server-side-fallback-2026-07-01"],
fallbacks: "default",
```